Restaurant menus get translated two ways in one hospitality product: a live editor where owners watch Claude work, and an overnight job that waits for complete responses. Both paths share tool definitions, and the developer needs to know where a setting for faster tool arguments applies.

That setting is the Claude API's `eager_input_streaming: true`, which streams a user-defined tool's input without buffering it first. It is the default choice for streamed requests, meaning any of these:

- `client.messages.stream(...)`
- `stream=True`
- the tool runner (beta) with streaming turned on

If the live editor uses one of these, its user-defined tools should carry the flag, provided the editor can handle invalid JSON. The overnight job is non-streaming. There the field is ignored and should not be set, so the definitions sent from that path should omit it.